Lena manages a boutique guesthouse. Her email is overflowing, she has a stack of applications for a front-desk job, and guests keep writing with questions. She wants to know what must be linked before an assistant can help.

Anthropic's Small Business plugin has a skill for each job, and its connector map states the requirements for each connected path. `inbox-manager` requires Gmail or Microsoft 365 and falls back to pasted or forwarded email text. `hiring-screener` requires Mail (Gmail or Microsoft 365) plus Calendar, and falls back to resume uploads with drafts for manual send. `ticket-deflector` requires any one of a payments connector (PayPal, Square or Stripe), a CRM or Mail, and falls back to pasted text. Linking Mail alone would therefore open `inbox-manager` and `ticket-deflector`, while `hiring-screener` would still need Calendar for its connected path.